Most tasks finish in acceptable time and a handful drag on: that pattern in a Claude API workload is not the same problem as every task being sluggish. The changes that shorten the usual wait differ from the ones that act on the stragglers. The cause behind the stragglers therefore has to be identified before a lever is picked. These tasks are known as slow outliers, or the slow tail.